**Fixing tool versions across several languages**

The maintainer of a code-migration service runs an agent on customer projects written in different languages. Results shift whenever a library updates, so she wants to name exact versions.

In Claude Managed Agents (beta), the `packages` field of a cloud environment installs software into the agent's sandbox, and specific versions can be pinned. Six managers are supported, each with its own entry syntax:

| Field | Ecosystem | Example entry |
| --- | --- | --- |
| `apt` | System packages (apt-get) | `"graphviz"` |
| `cargo` | Rust | `"hyperfine@1.18.0"` |
| `gem` | Ruby | `"rails:7.1.0"` |
| `go` | Go modules | `"golang.org/x/tools/cmd/goimports@latest"` |
| `npm` | Node.js | `"express@4.18.0"` |
| `pip` | Python | `"sqlalchemy==2.0.30"` |

The separator differs: gem takes a colon, pip takes `==`, and cargo, go and npm take `@`. With `limited` networking she must also set `allow_package_managers` to `true`.